**When does pay-via-agent-wallet come into play?**

The pay-via-agent-wallet skill, part of the Circle Skills plugin in the Claude marketplace, handles the paying side of USDC transactions for paid services. Its description says to use it when the user wants to call a paid API, look something up online, search for data, or get prices, odds or stats. More broadly, it applies when the user wants to use any paid service with automatic USDC payment. A user asking for prices from a paid API, for instance, matches the situations that pay-via-agent-wallet is written for.